`client.beta.agents.create` defines a GitHub agent for Claude Managed Agents in the Python SDK from a name, a model, MCP server declarations and tools. The `tools` list pairs the built-in `agent_toolset_20260401` with an `mcp_toolset` for GitHub. The `id` of the returned object is later passed as `agent` to `client.beta.sessions.create`.

```python
agent = client.beta.agents.create(
    name="GitHub Agent",
    model="claude-opus-5-6",
    mcp_servers=[{
        "type": "url",
        "name": "github",
        "url": "https://api.githubcopilot.com/mcp/",
    }],
    tools=[
        {
            "type": "agent_toolset_20260401",
            "default_config": {"enabled": True, "permission_policy": {"type": "auto"}},
            "configs": [
                {"name": "web_fetch", "enabled": False},
                {"name": "web_search", "enabled": False},
            ],
        },
        {"type": "mcp_toolset", "mcp_server_name": "github"},
    ],
)
```